An integration that views Zoom chat information may need to list shared spaces, see a space's members and channels, fetch a single shared space, list custom emojis, read a channel's pinned history messages, or call Get file info. According to the classic scopes reference bundled with the Zoom plugin in Anthropic's knowledge-work-plugins repository, these seven operations all sit under one classic OAuth scope labeled "View Chat Message Info", named `chat:read`.